**Installing once and staying current on a Mac or Linux machine**

Tunde, a graduate student in bioinformatics, keeps a note on his monitor reminding him to upgrade his command-line tools, and he ignores it for months. He wants an AI coding assistant on his MacBook and his Linux workstation without adding another item to that note.

The native install of Claude Code suits him. It is the recommended way to install Claude Code, and native installations update automatically in the background to stay on the latest version. On macOS, Linux and WSL, Tunde opens a terminal and runs the same command:

```bash
curl -fsSL https://claude.ai/install.sh | bash
```

Homebrew and WinGet installations of Claude Code behave differently: they do not auto-update and need manual upgrade commands. Windows PowerShell and Windows CMD have their own native install commands.